A maintenance manager once lost a week of reports when an old integration quietly stopped, and nobody knew whose job it was to repair it. Before trusting a new link, he asks what will go wrong this time. The custom-connector skill in Anthropic's Claude for Manufacturing plugin produces a failure-mode note that says how the connection breaks, what it looks like when it does, and who fixes it. The skill tells Claude to state this up front, while the customer is still paying attention, and never to leave it to be discovered for the first time in production. The breakages it names include token expiry and the renewal path, vendor API changes that arrive without warning, rate limits, schema drift at Tier 4 (a read-only database view) and task limits at Tier 5 (a Zapier bridge).